**Annotated capture: four lines from a Claude Opus 5 tool-call stream**

When you integrate directly with the Claude Messages API and set `"stream": true`, the response arrives as server-sent events. The lines below come from a `claude-opus-5` stream that answered "What is the weather like in San Francisco?" with a `get_weather` tool available. Most events are omitted.

```sse
data: {"type":"message_start","message":{"id":"msg_014p7gG3wDgGV9EUtLvnow3U","type":"message","role":"assistant","model":"claude-opus-5","stop_sequence":null,"usage":{"input_tokens":472,"output_tokens":2},"content":[],"stop_reason":null}}

data: {"type":"content_block_start","index":0,"content_block":{"type":"text","text":""}}

data: {"type":"content_block_start","index":1,"content_block":{"type":"tool_use","id":"toolu_01T1x1fJ34qAmk2tNTrN7Up6","name":"get_weather","input":{}}}

data: {"type":"message_delta","delta":{"stop_reason":"tool_use","stop_sequence":null},"usage":{"output_tokens":89}}
```

**Line 1.** The message opens with empty content and a `stop_reason` of `null`. Its usage object gives the first token report: 472 input tokens and 2 output tokens.

**Line 2.** A text block opens at index 0. The `text_delta` events after it spell out "Okay, let's check the weather for San Francisco, CA:". A `ping` event also appeared while this block was open.

**Line 3.** A second content block opens in the same message, and its `index` of 1 separates it from the prose. This event already tells you which tool was called (`get_weather`) and the call's identifier, which starts with `toolu_` here. It does not tell you the arguments, because `input` is the empty object `{}`. Those come in the `input_json_delta` events that follow.

**Line 4.** The `message_delta` event, sent just ahead of `message_stop`, finally sets `stop_reason` to `tool_use`. It also holds the second usage report, with 89 output tokens.